# How Anthropic checks a SPIRE-issued token

Workload Identity Federation (WIF) lets a workload authenticate to the Claude API with an identity token. With SPIFFE, the CNCF standard for workload identity, that token is a JWT-SVID: a signed JSON Web Token whose `sub` claim is the workload's SPIFFE ID. SPIRE is the open-source reference implementation of SPIFFE.

Validation has two parts. Anthropic looks for a registered federation issuer that matches the token's `iss` claim. It then fetches the JSON Web Key Set (JWKS), the signing keys, by way of that issuer's discovery document.

In SPIRE, two components supply these parts. SPIRE Server copies its `jwt_issuer` setting into the `iss` claim of each JWT-SVID it issues. The OIDC Discovery Provider, a standalone helper, serves the discovery document and JWKS at a host determined by its `domains` list. Both settings have to agree on one URL, and that URL is the one you register with Anthropic.

```text server.conf
server {
    trust_domain         = "prod.example.com"
    jwt_issuer           = "https://oidc-discovery.prod.example.com"
    default_jwt_svid_ttl = "5m"
    # ...
}
```

Here `jwt_issuer` holds the discovery provider's public URL, so `oidc-discovery.prod.example.com` must also be listed under the provider's `domains`.

The two hostnames in the file differ, which is allowed, because they do separate jobs:

| Name | Example | Role |
|---|---|---|
| Trust domain | `spiffe://prod.example.com` | Scopes the `sub` claim |
| Issuer URL | `https://oidc-discovery.prod.example.com` | Where Anthropic fetches signing keys |

Neither value is derived from the other, and no shared hostname is required.